**Changing what a running Claude Managed Agents session can see**

Files can be attached to or detached from a Claude Managed Agents session that is already running. A GitHub repository cannot be swapped that way: switching to another repo requires a new session, although the existing repository's token may be rotated after creation. Memory stores follow the same creation-only rule as repositories. All three kinds, `file`, `github_repository` and `memory_store`, are declared in the session's `resources[]` field.